Planning ahead for a backend upgrade, the developer of a street-parking app drafts a rule for Claude: call the old service until a certain month, and call the new one afterwards. It looks tidy, but it has an expiry built in.

An Agent Skill, the `SKILL.md` instructions that Claude reads when a task makes them relevant, should not contain information that will become outdated. An instruction of this kind will become wrong:

```markdown
If you're doing this before August 2025, use the old API.
After August 2025, use the new API.
```

The better layout drops the date condition and states only what applies now, at the top. With a placeholder host, it reads:

```markdown
## Current method

Use the v2 API endpoint: `api.example.com/v2/messages`
```

Anything worth remembering about the earlier API goes into a separate "Old patterns" section further down, away from the main instruction.